**Protecting another tunnel's installs while removing leftover credentials**

A Claude Enterprise MCP tunnel install that was pointed at the wrong tunnel can leave tokens and a certificate authority (CA) on that tunnel. The wrong tunnel may have installs of its own, so the cleanup after a domain or ID correction removes only what none of them uses.

For the CA, the evidence is a fingerprint comparison. An operator prints the CA fingerprint of the corrected install and of the wrong tunnel's installs, each under its own install name. Stopped installs are part of the list.

Suppose the corrected install is `mcp-tunnel`, and the wrong tunnel has a running install named `tunnel-east` and a stopped one named `tunnel-west`. If `tunnel-west` prints the same fingerprint as `mcp-tunnel`, the CA remains on the wrong tunnel even though the match comes from a stopped install. A revoked CA makes requests fail immediately on any install that still uses it, until an Owner adds it again or it is replaced. If neither install matches, an Owner revokes the CA with the fingerprint of `mcp-tunnel` on the wrong tunnel's page.

Tokens follow a similar rule. The candidates are the tokens that the corrected install and its added hosts used on the wrong tunnel, and an Owner revokes them on that tunnel's page. A token that `tunnel-east` or `tunnel-west` still uses is left in place.

All of this is skipped when no other tunnel is involved. For a research preview tunnel, identified by a **Beta** badge, a **Beta token** or the absence of a **Connect tokens** section, it applies only on release 3.0.0 or later.